# True or false: five claims about the `MessageParam` split

The Claude SDKs that send API version `2026-10-21` turn `MessageParam`, the type for one message in a Messages API request, into a union of user, assistant and system types. These claims test how far that change reaches.

**"The request body changes shape."** False. The Go SDK v2 and the Java SDK v3 send the JSON they sent before. Only the key order of a beta system message differs, and in Java v3 `role` now comes ahead of `content` there.

**"PHP arrays can drop `'role'` now."** False. Messages written as arrays need no edit, and the `'role'` key is still required. The classes are in `Anthropic\Messages`, with beta ones in `Anthropic\Beta\Messages`.

**"Some helper calls survive untouched."** True. In Go v2 these are `NewUserMessage`, `NewAssistantMessage`, `NewBetaUserMessage`, and `ToParam` on `Message` and `BetaMessage`. In Java v3 they are `addUserMessage`, `addAssistantMessage` and `addSystemMessage` given a `String`, `addMessage` given a `Message` or `MessageParam`, `Message.toParam()`, and `role()`.

**"Every Java `add…Message` method keeps its name."** False. The list-of-blocks variants are now `addUserMessageOfContentBlockParams`, `addAssistantMessageOfContentBlockParams` and `addSystemMessageOfBlocks`. They replace the v2 names ending in `OfBlockParams` and the v2 beta names ending in `OfBetaContentBlockParams`, on the builders of `MessageCreateParams`, `StructuredMessageCreateParams`, `MessageCountTokensParams` and `BatchCreateParams.Request.Params`.

**"A TypeScript interface can still extend `Anthropic.MessageParam`."** False in `@anthropic-ai/sdk` v1. An interface can't extend a union, and a class can't implement one. Name one role's type, or write an intersection:

```typescript
type StoredMessage = Anthropic.MessageParam & { id: string };
```